**What the Zoom plugin's Scheduler reference is for**

The Scheduler reference (`references/scheduler.md`) in the rest-api skill of the partner-built Zoom plugin for Claude says it is meant for endpoint discovery and inventory of the Zoom Scheduler API. It distinguishes itself from the skill's `examples/` folder, which it refers to as `../examples/`. That folder is intended for orchestration patterns and, the reference warns, should not be treated as canonical for path names.